**Work breakdown: who does what in an Inference hooks rollout**

A Claude Enterprise organization adopting Inference hooks, which obtain an allow or deny verdict from the organization's own AI security server before inference runs, can split the project among three groups.

| Group | Responsibility |
| --- | --- |
| Security, legal, and compliance teams | The audience that Inference hooks serve, and the Compliance API too; security and compliance teams use hooks to enforce data policies inline |
| Owner or Primary owner | Configuration in claude.ai, using the `organization:manage` permission that only these roles hold |
| Developers | The AI security server, an HTTPS service that evaluates each request |

**Configuration tasks.** The Owner allows Inference hooks for the organization, then sets up the AI security server and tests it. Two separate choices follow: what gets checked, and how failures are handled. Enforcing verdicts is also part of configuration. On the first choice, **Check prompts and tool calls** is on by default, `tool_call` events additionally need **Validate tool calls**, and `file` events need **Check files**.

**Development tasks.** Developers implement the request and verdict schemas, verify the signature on incoming requests, learn the operational semantics, and pick among the integration patterns. Signing follows the Standard Webhooks specification and begins once the organization generates its signing secret. The organization's security vendor may operate the server in its place.

**A scope note for all three groups.** File checks, which examine files that members upload on claude.ai, are a beta feature and leave some uploads unchecked, so the plan should not promise full file coverage. Inference hooks are also unavailable on Amazon Bedrock and Google Cloud.